**Will EFS add anything to our Anthropic invoice, or does it show up somewhere else?**

It shows up on your cloud bill. Anthropic doesn't charge for Enterprise Frontier Safeguards (EFS, in beta). Your cloud provider bills you for storage, reads, writes and key operations, along with any network transfer that applies.

On Claude Models on Google Cloud (Anthropic managed), the bucket is in Google Cloud Storage, and you should settle its cloud account and region before beginning setup. When weighing regions, remember that Anthropic reads and writes the bucket from its own regions, which can affect what you pay for network transfer.